Seeing `plugin:my-plugin:db` in Claude Code's `/mcp` list means that a plugin named `my-plugin` provides a server named `db`. Plugin authors add such a server when Claude needs tools that come from an external system. The component is an MCP server, and its declaration goes in a file called `.mcp.json`, placed at the plugin root.